A team that wants Claude working beside it inside Slack can add Claude to one of its channels. Once there, Claude answers whenever a person @-mentions it, and it also speaks up unprompted if it thinks a contribution would help. The Anthropic product that brings Claude into a Slack channel this way is called Claude Tag.